`client.messages.create` is the Python `anthropic` library call that generates the final answer at Level 3 of the Claude Cookbook's retrieval augmented generation (RAG) guide, published in July 2024. It names the model `claude-haiku-5-5` and sets `max_tokens` to 2500. The `messages` list holds one entry with the role `user`, and its `prompt` string contains the query, the retrieved documents and the instructions together.

```python
response = client.messages.create(
    model="claude-haiku-5-5",
    max_tokens=2500,
    messages=[{"role": "user", "content": prompt}],
)
```